The beta header for 1M context is no longer required for Claude Opus 4.6 and Claude Sonnet 4.6, now that the million-token window is generally available. Requests over 200K tokens work automatically on both models. Anthropic also stated what happens to integrations that already send the beta header: it is ignored, so developers do not need to make any code changes.